**Q: Inherited a repo that calls Claude Opus 4.1. Which model was named as its replacement, and how long was the notice?**

A: Anthropic recommended migrating to Claude Opus 4.8. The deprecation of Claude Opus 4.1 was announced on June 5, 2026, and its retirement on the Claude API was scheduled for August 5, 2026, two months later.

Search the repository for the model ID covered by the announcement, `claude-opus-4-1-20250805`, and plan to move those calls to Claude Opus 4.8, whose ID is `claude-opus-4-8`. Keep the two dates apart when you write up the migration: June 5 was the announcement, and August 5 was the scheduled retirement on the Claude API.